**The detail page of a local scheduled task in Claude Code Desktop**

A task's detail page is the control center for one local scheduled task, which is a job that starts a Claude Code session on your own machine at a time you chose. To reach it, open the **Code** tab, click **Scheduled** in the sidebar, and click the task in the list. Apps that still use the feature's earlier name label that sidebar entry **Routines**. The page lets you run the task now, pause or resume it, edit it, review its history, review its allowed permissions, and delete it.